The telehealth or support session app is the second of four scenarios in the Video SDK Flutter guide that ships with the Zoom plugin for Claude, in Anthropic's `knowledge-work-plugins` repository. It has two defining traits. The backend issues a session token per appointment, and the app controls audio and video with strict permission and consent flows.